**Q: I replaced the card on my Claude Max web subscription and the old one vanished from the billing page, so it's been deleted, right?**

Not necessarily. On Claude Pro, Max, and Ultra subscriptions purchased on the web, the billing page (Settings > Billing) shows only your current default card. Updating to a new card replaces the old one for billing purposes, so the old card is no longer charged, but it may remain stored with Anthropic's payment processor. There is no separate option to remove a card yourself. To have a previous card fully removed from your account, contact Anthropic's support team.